**Flags accepted by `claude agents`**

`claude agents` accepts two groups of flags, according to the Claude Code 2.1.143 changelog. The flags `--add-dir`, `--settings`, `--mcp-config` and `--plugin-dir` are applied both to the dashboard and to background sessions dispatched from it. The flags `--permission-mode`, `--model`, `--effort` and `--dangerously-skip-permissions` set defaults for the sessions dispatched from the view.